**I'm writing a shared client library, and some teams calling it are in ZDR organizations. What should it do about message threads?**

Give it a path that works without `thread`. Under legacy zero data retention (Legacy ZDR) and Enterprise Frontier Safeguards ZDR (EFS ZDR, in beta), the Claude Messages API blocks some `/v1/messages` requests that include `thread` and returns a `400` `thread_unsupported_request` error. The remedy is to send the full conversation without `thread`, so your library should be able to do that when it sees the error.

Only some requests are blocked, and message threads are not ZDR eligible even when a request succeeds. Using threads does not affect an organization's use of other ZDR-eligible features.